Lena maintains a TypeScript service that runs Claude Code without human input. A teammate told her that fast startup is what Anthropic intends for this kind of use, so she assumed she already had it and left her commands unchanged.

She does not have it yet. In Claude Code, the faster startup comes from `--bare`, and for now it must be requested with that flag. The current default for `claude -p` and the TypeScript and Python SDKs is to search for local `CLAUDE.md` files, settings and MCPs. The Claude Code team describes this default as a design oversight from when the SDK was first built and says the default will flip to `--bare` in a future version. Until then, Lena opts in by adding `--bare`, which is roughly 10× faster to start, and specifies what she needs through `--system-prompt`, `--mcp-config` or `--settings`.